An operations engineer at a software training firm wants her page to react when people arrive in a session and to chart how long entry takes. The sessions run in Client View of the Zoom Meeting SDK for Web.

Client View subscribes to events with `ZoomMtg.inMeetingServiceListener()`, which takes an event name and a function that receives the data. The `zoom-meeting-sdk-web` skill in the Zoom plugin of Anthropic's knowledge-work-plugins repository lists events including `onUserJoin`, `onUserLeave`, `onUserUpdate` and `onUserIsInWaitingRoom`. It also lists `onReceiveChatMsg` for chat, `onRecordingChange` for recording status and `onShareContentChange` for screen sharing. `onJoinSpeed` delivers join performance metrics, which the skill calls useful for performance monitoring dashboards.

```javascript
ZoomMtg.inMeetingServiceListener('onUserJoin', (data) => {
  console.log('User joined:', data);
});

ZoomMtg.inMeetingServiceListener('onJoinSpeed', (data) => {
  console.log('Join speed metrics:', data);
});
```